# Code review: a cache refresh policy for Claude agents

The pull request adds application settings, in Python, for a scheduler that resends an agent's cached prefix to the Claude Messages API during idle time. These keep-alive requests stop a 5-minute prompt cache entry from expiring.

```python
# Application-level settings; model names here are labels.
REFRESH_AFTER_MINUTES = 8
REFRESH_PARAMS = {"max_tokens": 0}
REFRESH_ENABLED_FOR = ["Claude Opus 5.5", "Claude Sonnet 5"]
REFRESH_WHEN_EVERY_TURN_IS_PAUSED = True
```

**`REFRESH_AFTER_MINUTES`: change to 4.** Eight minutes is too late. In Anthropic's October 20, 2026 test (10,000-token system prompt, three trials each on Claude Fable 5.1, Claude Opus 5.5, Claude Sonnet 5.5, and Claude Haiku 5.5), an unrefreshed entry was gone at 8 minutes every time, and the prefix was written again.

**`REFRESH_PARAMS`: fine for the tested models.** In that same test, a `max_tokens: 0` request at minute 4 produced no output, read the whole entry, and wrote nothing, and the request at minute 8 still got a full read. Claude Sonnet 5 was not among the four models.

**`REFRESH_ENABLED_FOR`: remove Claude Sonnet 5.** Its keep-alive requests, measured with `max_tokens: 1`, were 7.7% cheaper than the 1-hour cache duration with 5% of turns paused, roughly equal at 10%, and costlier with 6 minutes or more before every turn. Use the 1-hour duration there.

**`REFRESH_WHEN_EVERY_TURN_IS_PAUSED`: set to `False`.** With a gap of at least 6 minutes ahead of each turn, `max_tokens: 1` refreshes lost to the 1-hour duration on Claude Sonnet 5, Claude Opus 5, and Claude Opus 5.5. For Claude Opus 5.5 the extra cost was 4% to 6% at 6 minutes, 9% to 10% at 20 minutes, and 56% to 58% at 45 minutes.